Mend AppSec MCP, listed in the Claude marketplace, brings security into AI-assisted development workflows. AppSec is short for application security. Developers can use Claude with it to help in four ways: validating AI-generated code, checking libraries before an agent installs them, investigating findings that Mend.io has detected, and working through remediation. The remediation work draws on the security context Mend already has about the developer's application.